**Q:** Someone on my team said "the CLI handles the control plane" for Claude Managed Agents. What does that mean, and what's left for my Go service to do?

**A:** The phrase describes the recommended split of responsibilities.

The *control plane* is creating and updating agents and environments. That job goes to the Anthropic CLI: you keep the definitions as version-controlled files and sync them with `ant apply`.

The *data plane* is running sessions. Your application code owns it. The Go service holds the stored agent ID and supplies it to each `client.Beta.Sessions.New` call.

Under this arrangement, a change to an agent is a file edit followed by `ant apply`, and your service does not call `client.Beta.Agents.New` while handling requests. In-code creation remains available when provisioning has to happen programmatically.